Getting an answer from Claude that depends on external data takes more than a single question and reply. The developer's server and Claude pass messages back and forth: the server asks and explains how extra data can be obtained, Claude names what it needs, the server fetches and returns it, and Claude writes an informed answer. These four stages are called initial request, tool request, data retrieval and final response. Together they make up tool use, the process that developers implement with Claude on Amazon Bedrock to connect it to outside information.